The weekly report at a furniture retailer undercounts the review-summary jobs sent to Claude. Its Java code lists the message batches (groups of requests submitted for batch processing), reads what came back on the first page, and stops, so anything on later pages is missed.

In the Anthropic Java SDK, the synchronous call `client.messages().batches().list()` returns a `BatchListPage`, which holds one page of results. Calling `autoPager()` on it gives an `Iterable`, so an ordinary for-each loop walks through every `MessageBatch` on every page while the SDK fetches more pages as they are needed.

```java
import com.anthropic.models.messages.batches.BatchListPage;
import com.anthropic.models.messages.batches.MessageBatch;

BatchListPage page = client.messages().batches().list();

int total = 0;
for (MessageBatch batch : page.autoPager()) {
    total++;
}
System.out.println(total);
```

Both classes live in the `com.anthropic.models.messages.batches` package.